An agent that adjusts its `thinking` setting between two turns of the same message thread (beta, Claude Messages API; a short-lived server-side conversation) is rejected with HTTP 400, and the error lists the fields that differ. The same happens after editing `model`, `tool_choice`, `output_config`, `context_management`, `container`'s `skills`, top-level `cache_control`, the `anthropic-beta` value set, or anything in `mcp_servers` other than a server's authorization token. The error is `thread_fingerprint_mismatch`. Recovery means sending the entire conversation in a fresh create request with the desired settings and continuing from that new thread.